After a cleanup merge at a wholesale bakery, the developer opens claude.ai and sees that the add-on she had linked to the delivery-routes Slack channel is no longer linked. The merge deleted one small Terraform block that looked unused.

That block was an `anthropic_beta_claude_tag_bundle_target` resource. In Claude Tag, a Bundle target attaches a Bundle to a Slack channel or workspace, and destroying the resource in the Anthropic Terraform provider detaches the Bundle from wherever it was attached. So destroying it is the right move when a channel or workspace should stop using a Bundle.

When the goal is only to stop managing the attachment, use a `removed` block, or run `terraform state rm` before deleting the block. The Claude Tag API is in beta and available to Claude Enterprise organizations alone.